**`docker build` for the Claude apps gateway AWS image**

The `docker build` command for the Claude apps gateway AWS example (anthropics/claude-code) runs from the `terraform` directory with `..`, the `aws/` directory, as build context. The COPY sources `claude`, `gateway.yaml` and `rds-global-bundle.pem` are relative to that context. After an ECR login, the image is pushed to the `claude-gateway` repository.

```bash
aws ecr get-login-password --region us-east-1 \
 | docker login --username AWS --password-stdin <account-id>.dkr.ecr.us-east-1.amazonaws.com
docker build --platform=linux/amd64 --provenance=false \
  -f ../Dockerfile --build-arg CLAUDE_BINARY=claude --build-arg GATEWAY_CONFIG=gateway.yaml \
  -t <account-id>.dkr.ecr.us-east-1.amazonaws.com/claude-gateway:<version> ..
docker push <account-id>.dkr.ecr.us-east-1.amazonaws.com/claude-gateway:<version>
```